Filling in `organization_id` for the beta Anthropic Terraform provider on the Claude API means finding the organization's UUID first. The Claude Console lists it on its Organization settings page. A developer already working at a terminal can skip the Console: after logging in with the Anthropic CLI, one command shows the identical value, and that command is `ant auth status`.

```sh
ant auth status
```